## How to fix TLS handshake errors when installing Claude Code

A TLS handshake is the exchange that sets up an encrypted connection. These messages during a Claude Code install mean that it failed:

- `curl: (35) TLS connect error`
- `schannel: next InitializeSecurityContext failed`
- `Could not create SSL/TLS secure channel` (PowerShell)
- `Could not establish trust relationship for the SSL/TLS secure channel` (PowerShell)

The Windows errors `CRYPT_E_NO_REVOCATION_CHECK` and `CRYPT_E_REVOCATION_OFFLINE` have a separate cause, a blocked certificate revocation lookup, and a separate workaround. For the others, try the steps that apply to your system.

**1. Update the system CA certificates.** CA (certificate authority) certificates tell your system which servers to trust. On Ubuntu or Debian, run:

```bash
sudo apt-get update && sudo apt-get install ca-certificates
```

On macOS, update the operating system. The system curl relies on the Keychain trust store, and a macOS update refreshes the root certificates.

**2. Turn on TLS 1.2 in Windows PowerShell 5.1.** Set the protocol first, then launch the installer without leaving that window:

```powershell
[Net.ServicePointManager]::SecurityProtocol = [Net.SecurityProtocolType]::Tls12
irm https://claude.ai/install.ps1 | iex
```

**3. Look for proxy or firewall interference.** A corporate proxy that performs TLS inspection can cause any of the handshake errors above. It can also produce `unable to get local issuer certificate`, `unable to verify the first certificate`, or `SELF_SIGNED_CERT_IN_CHAIN`. In that situation, the install download has to trust the proxy's CA. On macOS and Linux that is done with the `CURL_CA_BUNDLE` and `NODE_EXTRA_CA_CERTS` environment variables, and for the PowerShell installer with the Windows certificate store.